**Q: I've heard that getting 720p or 1080p out of the Zoom Video SDK for Web depends on server headers, not only on client code. True?**

That is right. HD video (720p/1080p) in the Zoom Video SDK for Web requires SharedArrayBuffer, and that in turn needs COOP/COEP headers set on your server. To check whether HD is supported, call this on the stream object, which is available only after the session is joined:

```js
stream.isSupportHDVideo()
```

The Zoom plugin's video-sdk/web skill, in Anthropic's knowledge-work-plugins repository, also mentions a side effect: COOP/COEP headers block telemetry requests and cause CORS errors to `log-external-gateway.zoom.us`. The skill says those errors are harmless and don't affect SDK functionality.